**How to verify a new Claude apps gateway before developers use it**

Claude apps gateway is a self-hosted service, included in the `claude` binary, that lets Claude Code users sign in through a corporate identity provider (IdP) instead of holding API keys. It needs Claude Code v2.1.195 or later on the server and on every developer machine. Three checks show whether a new deployment can authenticate a real user. In Windows PowerShell, type `curl.exe` for the first two, because bare `curl` there is an alias for `Invoke-WebRequest` and rejects the flags.

**1. Fetch the discovery document.**

```bash
curl -s https://claude-gateway.internal.example.com/.well-known/oauth-authorization-server | jq
```

A response means that the gateway is up, the config is valid, and every boot check passed. It includes `issuer`, `device_authorization_endpoint`, `token_endpoint`, and `grant_types_supported`, which lists `urn:ietf:params:oauth:grant-type:device_code` and `refresh_token`. A failure means boot didn't complete, so read stderr.

**2. Request a device authorization.**

```bash
curl -s -X POST https://claude-gateway.internal.example.com/oauth/device_authorization | jq
```

This call exercises the device sign-in flow and proves that Postgres is reachable and writable. The JSON carries `device_code`, `user_code`, `verification_uri`, `verification_uri_complete`, `expires_in`, and `interval`. When it fails, inspect the connection string and the database role's grants.

**3. Complete the browser sign-in.**

Open the `verification_uri_complete` value in a browser and confirm the code. The browser should go to the IdP's sign-in page and, after you sign in, return to the gateway with a signed-in confirmation. If the IdP page never appears, compare the IdP's redirect URI with `https://<gateway>/oauth/callback`, since the two must match exactly. If the IdP sends you back with an error, the gateway's audit log records the reason, such as `email domain not allowed`.